**AWS Console, Admin API, Claude Console: where workspaces are edited on Claude Platform on AWS**

Both the AWS Console and the Claude Console have a **Workspaces** page for Claude Platform on AWS, and the Admin API has workspace endpoints. Any of the three can create an additional workspace, rename an existing one, or archive one. The Claude Console page carries a condition: those three actions are available there only to a user signed in with the Admin role.